Installing and running a modified version of GPL-covered software in a consumer product, or in something meant for incorporation into a dwelling, can require methods, procedures, authorization keys or other information beyond the modified source code. The license sets a standard for this material: it has to be enough that the modified object code is never stopped from functioning, or interfered with, solely because it was modified. The GNU General Public License v3.0, reproduced for FFmpeg 7.0.2 in THIRD_PARTY_NOTICES.md of anthropics/skills, names this material "Installation Information" for a User Product.